Mateo wrote a trip-planning script in which a `switch` statement calls `getForecast(input.city)` whenever Claude asks for a forecast. He wants to drop his hand-built loop but is unsure where that call would go afterwards. In the beta tool runner of the Claude TypeScript SDK, it goes in the tool's `run` function. A tool is a function you expose to Claude, and `run` holds the code that executes when Claude calls it. Mateo rewrites nothing in the lookup itself, because `run` can wrap the very function his manual loop called. He defines the tool with `betaZodTool()`, which needs Zod 3.25.0 or later:

```typescript
import { betaZodTool } from "@anthropic-ai/sdk/helpers/beta/zod";
import { z } from "zod";

const forecastTool = betaZodTool({
  name: "get_forecast",
  description: "Get the weather forecast for the next few days for a city.",
  inputSchema: z.object({
    city: z.string().describe("The city to check"),
  }),
  run: async ({ city }) => getForecast(city),
});
```

He then passes `forecastTool` in the `tools` array of `client.beta.messages.toolRunner()`.